**`provider` or `providers`? I keep mixing them up with aliased `anthropic` blocks.**

Singular for a resource, plural for a module. In a configuration for Anthropic's Terraform provider that has aliased blocks named `admin` and `research`, the two forms look like this:

```hcl
resource "anthropic_workspace" "research" {
  provider = anthropic.admin
  name     = "research"
}

module "research" {
  source    = "./modules/research"
  providers = { anthropic = anthropic.research }
}
```

The resource names a single block directly, while the module takes a map. A resource with no `provider` line uses the default, unaliased block. For a complete working layout, see the `managed-agents/multiple-identities` example in the `anthropics/terraform-provider-anthropic` repository, which also uses one module twice.